Sending output to a file, as in `docker build . > build.log`, can hold a Bash call in Claude Code's sandbox although its command is excluded. Heredocs such as `<<EOF` are redirections with the same effect, whereas `2>&1` is exempt because it merely duplicates a file descriptor. Subshells, command substitutions, and control-flow blocks like `if` or `for` can also keep a call sandboxed. Each of these shapes can override a matching entry in `sandbox.excludedCommands`, the list of commands meant to run unsandboxed.